**Check for Updates… and other ways to update Claude Desktop**

**Check for Updates…** is the menu item that updates the Claude Desktop app on macOS and Windows, while Linux uses a different route:

- **macOS**: select **Claude > Check for Updates…**
- **Windows**: select **Help > Check for Updates…**, or use the Microsoft Store if the app was installed from there
- **Linux**: update through apt
- **Managed updates**: if your organization turns off auto-updates, ask your administrator for the newer version